**Annotated log: four `400` responses from one sync run**

A nightly job syncs secrets into a Claude Tag Bundle, the object that holds credentials for Claude's requests, through the Claude Tag API (beta, Claude Enterprise organizations only). The job writes its own summary line for each failure. All paths are under `/v1/organizations/claude_tag/bundles/{bundle_id}`.

```
1  POST   /credentials                  400  (no code)
2  POST   /credentials                  400  (no code)
3  DELETE /credentials/{credential_id}  400  credential_read_only
4  POST   /credentials                  400  credential_limit_exceeded
```

**Line 1.** The job built `display_name` from a long ticket title of 310 characters. The maximum is 255 characters. Breaking a field limit produces a `400` that has no error code, so a missing code is a reason to measure the fields.

**Line 2.** A `basic` credential went out with an empty `username`. That field takes 1–512 bytes. The other name field worth measuring is a header's `name` on a `bearer` credential, which stops at 128 bytes.

**Line 3.** The target had `read_only` set to `true`. The API reads such a credential but refuses both updates and deletes, so the task goes to a person, who removes it in claude.ai.

**Line 4.** The Bundle already held 100 credentials. The job had added only 70, but the total includes those that people added, and colleagues had added the other 30. Every further add fails the same way while the Bundle is full.

The status is identical on all four lines, and the fixes differ: shorten or fill a field for lines 1 and 2, hand off line 3, and make room for line 4.